Staying on topic was not enough to pass the grading in Anthropic's Claude Cookbook guide to retrieval augmented generation (RAG), published July 2, 2024. An answer could discuss the right subject and still fail if it substituted claims of its own for the main distinction drawn in the reference answer. Claude 3.5 Sonnet, acting as the judge model in the recorded run, compared each Generated Answer from the pipeline against its Correct Answer on exactly that point. When the key distinction was absent, the end-to-end evaluation recorded `is_correct` as false.